# Questions and answers on conventions in the Eval-Driven Agent Development workshop

These answers cover the CLAUDE.md file of the Eval-Driven Agent Development workshop in anthropics/cwc-workshops, which instructs Claude on handling a slide-generating Claude Managed Agent and the TypeScript code around it.

**How does the agent come into existence?**
Its YAML definition is piped to the `ant` CLI when the user asks for the agent resources to be set up:

```
ant beta:agents create < ./resources/agent.yaml
```

**Where do the returned values go?**
The `id` and `version` from the output are inserted as additional keys at the very top of the agent's YAML file, above existing keys such as `name`. The values `AGENT_ID` and `ENVIRONMENT_ID` in `src/create-slides.ts` are updated as well.

**Why does the environment file have no `version` key?**
CLAUDE.md states that environments are not versioned, whereas agents are. For that reason `workshop-pptx.environment.yaml` records the returned `id` alone, and the agent YAML records both values.

**May Claude write a type guard signature when filtering out nulls?**
No. An explicit type guard signature is the `x is Foo` annotation in the following predicate, and the style rules say never to add it:

```ts
.filter((x): x is Foo => x !== null)
```

**What is written in its place, and on what grounds?**
The plain predicate is enough:

```ts
.filter((x) => x !== null)
```

CLAUDE.md explains that TypeScript infers type guards in its latest versions and calls the unannotated form more type safe.